**Looking things up online in HIPAA-configured Claude Code and Cowork**

Searching the web and retrieving a specific URL are handled differently once a Claude Enterprise organization applies the HIPAA configuration, which brings local Claude Code and Cowork under Anthropic's Business Associate Agreement (BAA). Retrieving a URL, called web fetch, is off and cannot be enabled. Searching, called web search, is covered by the BAA. Claude Code members have it right away, while Cowork members get it only after an Owner goes to Organization settings > Capabilities and enables Web search.